A platform team lead has written her own code for controlling a browser on Claude's behalf, and she wants to know whether the sample's main loop must be rewritten to use it. In the Browser Toolset Quickstart in anthropics/claude-quickstarts, another driver works the same way as the example one. A driver is the code that runs the model's browser calls, such as `navigate` and `left_click`. The `run` script (`run.py` or `run.ts`) uses only the SDK's abstract browser toolset, the class that the example driver subclasses.

The steps are therefore the same for her driver. She builds it, passes it in `tools`, loops over the tool runner, and closes the driver when the loop ends.